To try Claude Cowork on this week's work with something matched to a particular job, a user can install the plugin that sits closest to their role. The path for doing so is Customize, then Plugins. Both the selection rule (nearest to the role) and the test material (that week's version of the work) come from the Claude Academy course "Introduction to Claude Cowork".